**Q: How do I watch a Claude Managed Agents session live from Ruby? I'd rather not loop over a list call every few seconds.**

A: Use the server-sent events (SSE) stream. In the Ruby SDK's beta namespace, `client.beta.sessions.events.stream_events(session.id)` opens it and `stream.each` hands you each event. Order matters: open the stream first and send your `user.message` second, because a stream delivers only events that occur after it opens.

```ruby
stream = client.beta.sessions.events.stream_events(session.id)

client.beta.sessions.events.send_(
  session.id,
  events: [{
    type: "user.message",
    content: [{type: "text", text: "Review the auth module"}]
  }]
)

stream.each do |event|
  puts "#{event.type}: #{event.id}"
end
```

The sending method is spelled `send_`, with a trailing underscore, so that it doesn't shadow `Kernel#send`.